**Decision guide: Preparing Claude Code's model list and sign-in for your developers**

These questions are for administrators who are setting up Claude Code for an organization. They follow Anthropic's changelog entry on the `modelPicker` and `modelPricing` settings, which curate the model list and show contracted prices.

**Is the entry meant for you?** Anthropic addresses it to IT and admins, and it names three account types: Team, Enterprise and API.

**Do you want Amazon Bedrock or Google Cloud models on the list?** The `modelPicker` setting defines an ordered, labeled set of models that developers see under the `/model` command. Model IDs from Amazon Bedrock and from Google Cloud can both be part of that set.

**Should the built-in models stay on the list?** There are two options for the curated set:

- Add it to the built-in lineup if developers should see your entries alongside the models that Claude Code already lists.
- Replace the built-in lineup if your set should stand in place of it.

An administrator with a few labeled Bedrock model IDs, for example, could add them to the existing lineup or make them the whole list under `/model`.

**Does your organization allow API keys?** If it doesn't, developers can now sign in to Claude Code with their Console account. They run the `/login` command to do so, and no one needs to create an API key as a first step. Anthropic describes this route for organizations where API keys aren't allowed.